How many AI pilots should a life sciences organization start with? Anthropic ties the answer to readiness. One or two narrow pilots, launched only after executive sponsorship and governance are in place, suit building readiness (8 to 15 points). Three to five strategic pilots, run while foundational gaps are addressed, suit moderate readiness (16 to 29 points). A comprehensive program with multiple pilots across functions suits high readiness (30 to 48 points). The points come from the Life Sciences AI Adoption Index, whose scoring guide sets these bands.